**Settings that leave a commerce agent's cached prompt unchanged**

Guardrail limits, memory settings, cart caps and latency knobs do not appear in the static system text or tool list of the anthropics/commerce-agents reference agents. The latency knobs in question are `eager_tool_dispatch`, `rolling_conversation_cache` and `eager_partial_frames`. On the other side of the line sit skills, presentation extensions and delegates, which do become prompt bytes and so alter the cached prefix when changed. The commerce-prompt-caching skill points to `tests/test_role_registries.py` as the file that asserts this split for each of them.